**Q: I'm browsing Anthropic's anthropics/cwc-workshops repository on GitHub and found a skill called `incident-triage-runbook`. What is it for, and when is an agent supposed to use it?**

It is an SRE team's runbook for triaging production latency and error-rate incidents, written as a skill for the "Ship Your First Managed Agent" workshop. That workshop is built on Claude Managed Agents, and its production system is a fictional e-commerce stack whose dashboard runs on mock data.

The skill's description names the situations that call for it: investigating an incident, a latency spike or elevated error rates, or being asked "what caused X" about a production service. Its body gives an order of operations, a list of code changes that have caused trouble before, and a write-up format. The workshop is a sample and is not maintained.